The RainFocus connector for Claude lists several write capabilities. Claude can update exhibitor and booth records, including staff assignments. It can create and manage meetings and add participants to them, create and update accounts, and manage registration codes. A RainFocus admin enables write actions tool by tool. The Claude marketplace listing also says the connector can check availability for meeting programs.